A checker that reviews another agent's work without seeing how it was produced has grounds for a separate context, as do several fresh contexts exploring separately. So does a subagent that reads far more than the main agent will need afterwards. The remaining ground is a problem skills cannot fix: truly contradictory instructions, or a main agent that measurably chooses the wrong tools when everything is loaded. At least one of these three must hold, backed by a recorded number or code line, for a subagent to earn its own context in the audit step of Anthropic's single-agent-loop-kit.